A bookkeeper serving a crypto-native client cares mostly about network fees on a couple of wallets. She dreads a long questionnaire before Claude Code starts looking for entries to merge.

Step 0 of the `tres-rollup-rules` skill, in the TRES Finance plugin, keeps scoping light. It defaults to all wallets and all non-spam asset classes, and she can narrow either, for example to specific wallets or "just stablecoins". She can also give optional clustering hints such as "focus on gas fees" or "group ETH transfers by methodId".

The skill tells Claude to confirm scope briefly and then start. Its sample confirmation reads: "I'll look for rollup candidates across all wallets and all assets (analyzing all history). Rules I propose will be open-ended unless you want them date-bounded. Starting now."